**Runbook: turning on outbound web identity federation for Claude Platform on AWS**

*Scope.* Run this once for each AWS account that will call Claude Platform on AWS. A team with separate staging and production accounts runs it in both, because the setting is per account and starts out disabled everywhere.

*Why it is required.* Anthropic operates Claude Platform on AWS, while AWS supplies the authentication layer. The gateway links the two by calling `sts:GetWebIdentityToken` server-side, which produces a JWT that is passed along to Anthropic. That call depends on the STS capability named outbound web identity federation.

*Step 1: confirm that your AWS credentials work.* The same command is the check for credentials used with SigV4 (AWS Signature Version 4) request signing.

```bash
aws sts get-caller-identity
```

*Step 2: enable the capability.*

```bash
aws iam enable-outbound-web-identity-federation
```

A reply of `[ERROR] (FeatureEnabled) ... already enabled` needs no action. The account already has the setting on, so proceed.

*Step 3: verify.* This command confirms the setting and returns the account's issuer URL.

```bash
aws iam get-outbound-web-identity-federation-info
```

*Symptom of a skipped run.* Every request fails with "Outbound web identity federation is disabled for your account". No setup error on Claude Platform on AWS occurs more often, and step 2 resolves it.

*Related banner.* During sign-up in the AWS Console, the first submit may show "Sign-up failed: Failed to enable OutboundWebIdentityFederation". The remedy there is to click **Continue** again, since the IAM enablement can take a moment to apply.